Sixteen specialized skills come with a single Claude marketplace plugin, and they run "from dashboard extensions and backend APIs to site widgets, service plugins, and CMS data collections." Their purpose is to cover the whole Wix CLI (command-line interface) development workflow for people building Wix sites and apps with AI assistance. The plugin that supplies those 16 skills is the Wix plugin for Claude.